A subtitling service wants every job in a film series to run on exactly the same assistant setup. Its developer knows that a number identifies each revision of the setup, but has been guessing it by counting changes in the team chat.

Claude Managed Agents hands that number out directly. An agent is the stored configuration that sessions run on, and both `agents.create()` and `agents.update()` return its `version` in the response. Store that integer alongside the `agent_id`. For an agent that already exists, call `GET /v1/agents/{id}` and read `.version`, which gives the current latest version.

With the Python SDK, the returned value goes straight into the session:

```python
session = client.beta.sessions.create(
    agent={"type": "agent", "id": agent.id, "version": agent.version},
    environment_id=environment_id,
)
```

Here `agent` is the object returned when the agent was created or updated.